**I figured `rawMaxTokens` was the model's real context window and `maxTokens` was the reduced one. Have I got that right for `getContextUsage()` in the TypeScript Agent SDK?**

No, `rawMaxTokens` carries the same value as `maxTokens`. That value is the window the session's usage is measured against. It is the model's context window, unless a lower auto-compaction window applies, in which case it is that lower window.

Two other fields build on it. `totalTokens` is the session's current context usage, and `percentage` expresses `totalTokens` as a rounded percentage of that same window.

```typescript
// q is the Query object that query() returned
const usage = await q.getContextUsage();
console.log(`${usage.totalTokens} of ${usage.maxTokens} tokens (${usage.percentage}%)`);
```